**Q: We run several instances of our MCP server. For Claude uploads, can `requestState` just be base64-encoded JSON, or live in one instance's memory?**

Neither approach gives it the protection it needs. `requestState` is the string that your server creates on the first call of an upload and that Claude returns unchanged on the second, under the experimental `io.modelcontextprotocol/files` extension. You have two options:

* **Lookup ID**: keep the contents in storage that all your instances share, and use a random ID that looks them up as `requestState`.
* **Sealed string**: put the contents in the string itself, sealed with authenticated encryption and a key that all your instances hold.

Plain encoding isn't sealing, and one instance's memory isn't shared storage.